Two questions come up after starting a Claude Managed Agents (beta) session with `agent_with_overrides`: which configuration is actually in effect, and which agent was the starting point? The create response answers both in one place. The configuration it reports already has the overrides applied. The identity it reports, through `id` and `version`, is still that of the base agent and version underneath the overrides. Both are found in the response's `agent` object, called `Agent` in the C# and Go SDKs.